**A dossier on a disease, or openFDA recall and shortage data**

Building a dossier on a disease or condition is a capability of one Claude Science plugin in Claude. The same plugin covers openFDA for recalls, shortages, adverse event reports, drug labels, and the National Drug Code Directory. It also spans Drugs@FDA, Open Targets, ClinicalTrials.gov, ChEMBL, and PubMed. Its name is Drug research, and it is one of the life sciences plugins.